Enterprise Frontier Safeguards (EFS) comes with three guarantees listed by Anthropic. The first is zero data retention: neither Anthropic nor the cloud provider retains the customers' data. The second is no human review by Anthropic or the cloud provider, meaning only automated safety monitoring and the storage owner (the company building on Claude or its customer) access stored inputs and outputs. The third is no training on the data: inputs and outputs are used only for automated safety monitoring, never for model or classifier training.